"List project collaborators" is an endpoint of the Claude Compliance API. It is a GET request whose path contains the project's identifier in the `{project_id}` placeholder:

```
GET /v1/compliance/apps/projects/{project_id}/collaborators
```

The endpoint lists three kinds of collaborator on the project named in the path: users, groups, and organization-wide grants.